An empty tab identifier, one longer than 4,096 characters, or one containing a control character or a Unicode line or paragraph separator calls for an error result from your application, with no `browser_state` tab report attached. The check matters because the Claude API copies the identifier Claude supplied into the text it writes for the result, so the value is held to the same limits as identifiers in the tab report. It applies to the `tab_id` input of two browser use tool (`browser_toolset_20260801`) members: `switch_tab` and `close_tab`.